**Q: Weak versus strong copyleft: which licenses go where in the claude-for-legal `oss-review` skill?**

The ip-legal plugin's `oss-review` skill separates them by how much source code must be disclosed.

| Bucket | Licenses | Key obligations |
|---|---|---|
| Weak copyleft | LGPL-2.1, LGPL-3.0, MPL-2.0, EPL-1.0, EPL-2.0, CDDL | File-level or library-level source disclosure; linking rules vary |
| Strong copyleft | GPL-2.0, GPL-3.0, AGPL-3.0, OSL, EUPL (depending on version) | Broad source disclosure; AGPL extends to network use |

EUPL's placement is conditional on the version in use. The skill presents this as a first-pass classification, and anything that classifies as strong copyleft is evaluated by an attorney before the dependency ships or the code is released.